A new maintainer of the Claude Agent SDK for Python wanted to know how a fresh version reaches users, and whether she would have to look after two separate pipelines. The repository, anthropics/claude-agent-sdk-python, publishes the PyPI package `claude-agent-sdk`, and it has two ways to release.

The first is automatic. It is triggered by a bump in the version of the Claude Code CLI that ships bundled inside the package. The second is manual, and someone starts it from the GitHub Actions UI.

The two paths differ in how they start, but they end in the same place. Both call one reusable workflow, `build-and-publish.yml`, which does the building and publishing. For the maintainer, this meant that the steps after the trigger lived in a single file, whichever path a release took.